**When I @-mention a subagent in Claude Code, my text goes straight to that subagent word for word, doesn't it?**

No. Claude still receives your full message, and Claude is the one that writes the subagent's task prompt, basing it on what you asked for. The mention's job is to tell Claude to run that particular subagent for one task.

To make the mention, type `@` and choose the subagent from the typeahead list, just as you would when @-mentioning a file. The result looks like this:

```text
@"code-reviewer (agent)" look at the auth changes
```

Here Claude reads the request about the auth changes and composes the prompt that `code-reviewer` works from.